**I kicked off a long job as an MCP task. How do I see whether it's still going?**

In SEP-1686, the MCP tasks proposal created 2025-10-20, the party that created the task checks its state by sending `tasks/get` with the `taskId` in `params`. The proposal's sample reply looks like this:

```json
{
  "jsonrpc": "2.0",
  "id": 3,
  "result": {
    "taskId": "786512e2-9e0d-44bd-8f29-789f320fe840",
    "keepAlive": 30000,
    "pollFrequency": 5000,
    "status": "submitted",
    "_meta": {
      "modelcontextprotocol.io/related-task": {
        "taskId": "786512e2-9e0d-44bd-8f29-789f320fe840"
      }
    }
  }
}
```

Besides echoing the ID, it reports `keepAlive` of 30000, `pollFrequency` of 5000 and a `status` of `"submitted"`; these are example values. The design is the experimental one from the `2025-11-25` specification, preserved as a historical record.